**Q: I've had projects in claude.ai for a long time, with my chats and uploaded files. Why don't I see any threads in them?**

What you have are classic projects, the earlier kind of project in claude.ai chat and Cowork. A classic project collects conversations and reference files in one place. It has neither threads nor a Project coordinator.

Threads come with the newer Projects feature in Claude Code, in public beta, where Claude coordinates work from one ongoing conversation and starts a session for each task. You can upgrade a classic project you created from its page, although some can't be upgraded, such as shared or archived ones. Upgrading creates a new project and archives the original.